**Q: Asking the Common Room plugin about buying signals or quiet accounts: which record type?**

Most likely `Organization`, the object type for accounts already in the Common Room workspace. The Prospector usage guide in the plugin's prospect skill has a table matching what a user says to the likely object type, and two of its examples concern existing accounts: "Which of my accounts are showing buying signals?" and "Show accounts that haven't engaged in 90 days". Both map to `Organization`. This fits what the guide says about the type: `Organization` records carry signal history and support signal-based filters, whereas `ProspectorCompany`, the type for net-new companies, offers firmographic and technographic filters only.